**Resuming a Managed Agents session that paused at its budget cap**

Work that stopped because a Claude Managed Agents session hit its budget cap continues once the budget is updated, and no separate resume step is needed. A developer has two choices, both limited to sessions that were created with a budget. To keep a limit in place, update the session with a replacement cap in `max_list_cost`. To let the session proceed with no cap, update it with `"budget": null`. Managed Agents is a beta feature that uses the beta header `managed-agents-2026-04-01`.